Every night, a cron job at a theatre box office copies its seating agent's note on group discounts into a spreadsheet, just so staff can tell when it changed. The copy job is unnecessary.

Claude Managed Agents memory stores (beta) already keep that trail: every mutation to a memory creates an immutable memory version. Listing versions returns the store's history, newest first, and the `memory_id` filter narrows it to a single memory. In Python, where `store` is the memory store and `mem` is the discount note:

```python
versions = client.beta.memory_stores.memory_versions.list(
    store.id,
    memory_id=mem.id,
)
for version in versions:
    print(f"{version.id}: {version.operation}")
```

The first line printed is the most recent change. History is limited: each version is kept for 30 days after it's written, although the recent versions of a live memory are always kept. For a longer record, the developer exports versions through the API.